A junior developer has written her first browser test file and wants it examined before she sends it to a senior colleague. Her team already uses TestDino, and her coding agent is connected to it.

Audits are one of the capabilities listed for TestDino Plugins: the plugin can run the TestDino audit flow on Playwright test code. Since her file is a Playwright spec, meaning a file of Playwright tests, she can ask for the audit in natural language with the example prompt from the TestDino Plugins README:

```text
Run a TestDino audit on this Playwright spec
```

The request goes through the TestDino MCP server, the service that connects AI coding agents to TestDino. The audit capability is described for Playwright test code specifically.